**Referring to a Claude Code session without its id**

Someone who remembers what a session is called but not its id can type a piece of the name instead. This option arrived on October 5, 2026, in version 2.1.290 of Claude Code, and it covered two CLI commands: the one for attaching to a session and the one for its logs. They are written `claude attach <name>` and `claude logs <name>`, and a partial session name can fill the `<name>` slot.